Respond automatically is a channel setting for Claude Tag that lets Claude act on new bug reports without being tagged. This kind of ongoing task is called standing work. With the setting on for the channel, a user sends one instruction message. From then on, Claude tries to reproduce each new bug report and posts either a draft pull request or an account of what it tried.